**If an agent pokes around inside its pod, will it find my environment key? I figured every sandbox needs a copy.**

With the `cma-sandboxes` Helm chart for Claude Managed Agents (beta), the sandboxes don't get one. The environment key is held only by the dispatcher, the chart component that polls the environment's work queue and gives each session a pod. The session pods are fenced in other ways too. Each one runs under gVisor, sits behind the network policies that the chart installs, and has a filesystem and resource limits separate from those of the other pods.